Email invitations to a Claude artifact, a beta feature, can be sent by the artifact's owner. Team and Enterprise plans extend this: anyone who can edit the artifact may invite people too, and that includes editors who were themselves invited from outside the organization. Whenever someone other than the owner invites a person or changes an invited person's access, the owner receives a notification.